**Following a mistyped model ID through Python error handling**

A typo in the model ID makes the Claude API return 404, and in the Anthropic Python SDK the first clause below, `anthropic.NotFoundError`, catches it. Too many requests return 429, which calls for backing off and retrying under `anthropic.RateLimitError`, unless a monthly spend cap caused it. Remaining non-2xx responses land in `anthropic.APIStatusError`. When the network fails and no response arrives, control reaches `anthropic.APIConnectionError`.

```python
try:
    msg = client.messages.create(...)
except anthropic.NotFoundError as e:        # 404
    ...
except anthropic.RateLimitError as e:       # 429
    ...
except anthropic.APIStatusError as e:       # other non-2xx
    print(e.status_code, e.message)
except anthropic.APIConnectionError as e:   # no response
    ...
```